An advertising tool shows marketers two competing taglines by firing two follow-up calls from the same point in a conversation. Its developer plans to reuse one stored response identifier for both calls.

With message threads, the beta Claude API feature (header `message-threads-2026-08-12`) that continues a server-held conversation through `previous_message_id`, the plan doesn't work. A thread is append-only, and each response `id` can be continued once. The application always continues from the thread's latest response `id`, replacing the stored value after every turn.

A second tagline from the same point is a branch, and branching needs a new thread. The tool sends its own copy of the conversation up to that point, plus `system` and `tools`, with `"thread": {"type": "create"}`, then continues that branch from the new response `id`. Editing an earlier message follows the same route.